Overnight, the grading step for a Claude-powered plant disease identifier crashed several times, and the Python test script simply caught the exceptions and moved on. By morning nobody could say what had gone wrong or how often.

In the `/claude-api build-eval` layout, such failures go to `errors.jsonl`, a sidecar file with one line per failed attempt. It covers attempts that produced no scorable output: an API error that survived the retries, a tool exception, a hit on the wall-clock ceiling (the hard limit on total time per case), a grader crash, or a served-model mismatch. Each line records the failure class and the retry count, plus `model` and `usage` if the call completed. The eval report then shows the error count for each variant next to its case count, so the lost attempts are visible beside the scored ones.